Months after launch, a developer gave her payroll-entry agent the ability to drag items. It began dragging without asking anyone, because her approval list named only the actions that existed when she wrote it.

This follows from how `confirm` was written. In the computer toolset, in beta in the Claude Python and TypeScript SDKs, `confirm` is the approval callable passed to the driver, the class that operates the desktop. One that asks only about a listed set approves every other tool, including tools added later.

To fail closed, reverse the list. Approve only the tools with no effect on the desktop, which are `screenshot`, `zoom`, `cursor_position`, and `wait`, and ask about all others. `ask_user()` is her own function.

```python
from anthropic.tools.computer import BetaComputerConfirmContext

NO_EFFECT = {"screenshot", "zoom", "cursor_position", "wait"}

def confirm(context: BetaComputerConfirmContext) -> bool:
    if context.member in NO_EFFECT:
        return True
    return ask_user(f'Allow the "{context.member}" tool?')
```